"Skip the conversion if both sides are under 1,568 px" is the shortcut in a theater company's script-markup tool. Its A4 pages, scanned at 130 DPI, measure 1075×1520, so the shortcut applies. Yet highlights on stage directions miss their lines.

Side length is only one of two checks Claude makes on images sent to the Claude API. The visual token limit can force a resize when neither side exceeds the edge limit, and overlooking it is the most common cause of misaligned coordinates. Cost is `⌈width / 28⌉ × ⌈height / 28⌉`, here 39 × 55 = 2,145 tokens. A standard-tier model's budget is 1,568, so the page becomes 924×1307.

The developer can upload pages already resized to 924×1307, or multiply each returned x by 1075 / 924 and each y by 1520 / 1307. The shortcut should test token cost as well.